**Q: We already call api.anthropic.com for everything. Can I unlink a Linked billing customer there and skip the auth.claude.com revoke call?**

Yes. In the Claude Platform OAuth beta, the Claude API has an unlink endpoint: `POST /v1/user_profiles/{id}/unlink`. Put the customer's user profile ID in the path and your app's client ID in `oauth_app_id`.

Its effect matches a revocation request to `auth.claude.com` sent with `user_profile_id`: every connection of your app on that profile ends. The response includes `revoked_connection_ids`. An empty value there means that no connection was active.